An engineer at a tutoring company needs the in-meeting messages and the tutor's shared slides from each Zoom lesson, but no camera footage. He has to tell Zoom which kinds of data to send.

Zoom RTMS identifies media types by bitmask values, which are numbers combined with bitwise OR. The RTMS media-types reference in the Zoom plugin for Claude lists them:

| Type | Value | Event | Content |
|---|---|---|---|
| Audio | 1 | `audio` | PCM audio samples |
| Video | 2 | `video` | H.264 encoded frames |
| Screen Share | 4 | `sharescreen` | Separate from video |
| Transcript | 8 | `transcript` | Real-time speech-to-text |
| Chat | 16 | `chat` | In-meeting chat messages |
| All | 32 | all events | All media types |

For slides and messages, he combines Screen Share and Chat as `4 | 16`, which is 20, and handles the `sharescreen` and `chat` events. The value 32 would request every media type.